Download file content and Get file metadata are the Compliance API endpoints for an ID taken from a chat message's `files` array or from a `project_file` attachment. A second pair, Download a Claude-generated file and Get generated-file metadata, serves IDs from a message's `generated_files` array, and both accept every ID found there. In each pair, the first returns content and the second returns metadata only. These endpoints are available to Claude Enterprise organizations.